**Memory files as a recovery mechanism**

Memory files, the files that Claude keeps under `/memories` through the Claude API's memory tool, can serve as a recovery mechanism for software projects that run across multiple agent sessions. For that role they need deliberate setup, not ad hoc notes written as the work goes along. With planned files in place, every new session picks up from the state that the previous session recorded. This arrangement is known as the multisession software development pattern.